Deciding faster on a trip is the benefit that one Claude marketplace listing claims for its flight and hotel plugin. The traveler says where they would like to go and when they would like to travel, and the plugin, by the listing's account, quickly returns the options that are cheapest and best. The plugin described this way is eDreams.